A bookkeeping agent on Claude Opus 5.6 reconciles invoices across dozens of tool calls, and the app repeats one reminder after the results of each round. Fearing the model would read the same sentence forty times, the developer wrote cleanup code that strips old copies before every request.

That code should go. With turn-scoped system messages in the Messages API, which are `role: "system"` messages carrying `clear_at: "next_user_message"`, every earlier copy stays where it is in `messages`. The model receives only the copies positioned after the last user message, and a message containing just `tool_result` blocks counts as one. Older copies render nothing, so the reminder never accumulates.

Each round, the app simply appends a fresh copy after the tool results. The feature is in beta and requires the `mid-conversation-system-clear-at-2026-08-21` header.